**Files API operations: what uploads support**

The Files API on self-hosted Claude Managed Agents, currently in preview, gives clients four operations on the files that they send: upload, list, read metadata, and delete. Downloading an upload isn't among them. Downloads exist for a different kind of file, namely those that an agent writes under `/mnt/session/outputs` in its sandbox, on deployments where the server copies files out.